Both the SigV4 (AWS Signature Version 4) signature on a request and the base URL it goes to depend on an AWS region, which is why Python code calling Claude Platform on AWS gets an error if no region can be found. No built-in default fills the gap. The way around the requirement is a pairing: authenticate with an API key, and put a base URL in the `ANTHROPIC_AWS_BASE_URL` environment variable. With that pairing in place, the beta Python client, `AnthropicAWS`, runs without a region.